Elena is moving a meeting assistant from her desktop to a server with no screen, running in a container. The bot feeds Zoom audio to a transcription service, so she needs to know what extra setup sound capture takes there.

According to the Meeting SDK Linux guide in the partner-built Zoom plugin (anthropics/knowledge-work-plugins), raw audio requires PulseAudio setup in Docker or headless environments. There are two parts: install the `pulseaudio` package, and write a file at `~/.config/zoomus.conf` with a `[General]` section holding `system.audio.type=default`. The guide's Dockerfile does both in its runtime stage:

```dockerfile
# PulseAudio setup (required for raw audio)
RUN apt-get update && apt-get install -y pulseaudio && \
    mkdir -p ~/.config && \
    echo "[General]\nsystem.audio.type=default" > ~/.config/zoomus.conf
```

The guide's resilient bot checklist repeats the PulseAudio requirement.